During a demo rehearsal, Lena, a sales engineer, clicked through the Zoom authorization screen three times to practice. Her script still held the token from the first pass, and Zoom now says it has been revoked, though nobody revoked anything on purpose.

According to the OAuth error reference in the Zoom plugin, a partner-built Claude plugin in the anthropics/knowledge-work-plugins repository, this is error 4741, "The token has been revoked." It happens when you perform multiple authorizations. Only the last token issued is considered valid, and the previous ones are invalidated, so Lena's second and third passes left her first token unusable.

The fix is to use the most recent token from the latest authorization. Lena should replace the stored token with the one issued on her third pass.